# How to rotate an OpenTelemetry destination's credentials with Terraform

An `anthropic_telemetry_destination` in the Anthropic Terraform provider represents one of your organization's OpenTelemetry destinations, which exports to your observability platform. These steps replace its credentials on the Claude API.

1. **Find out which Anthropic credential the provider block uses.** The provider takes the first one it finds, starting with `profile`, `api_key`, or `auth_token` in the block and then `ANTHROPIC_API_KEY`.

2. **Make sure it is an `org:admin` token.** Use a federation profile whose rule has `org:admin`, or a login with `--scope org:admin`. The alternatives fall short:
   - A workspace-scoped Developer API key isn't accepted for OpenTelemetry destinations, workspaces, workspace members, external keys, or organization user data sources.
   - An Admin API key is accepted for that group, but changes to destinations, workspace members, or external keys should use an `org:admin` token.
   - A personal or service account key scoped to the organization is also the wrong choice for changing those three kinds of resource. It can manage workspaces if its user or service account has the admin organization role. It can't manage service accounts, workspace service accounts, or federation resources, and it manages Claude Managed Agents resources only when the block sets `workspace_id`.

3. **Leave `workspace_id` out if the token's only scope is `org:admin`.** That credential is organization-level, and a block that uses it can't set `workspace_id`.

   ```hcl
   provider "anthropic" {
     organization_id = "00000000-0000-0000-0000-000000000000"
   }
   ```

4. **Apply the change, and check that it succeeded before revoking the old credentials.** If an apply replaces the destination's credentials and the API refuses the organization-scoped key, the destination keeps the old credentials. Its exports stop as soon as your observability platform revokes them.